Five Opus models, three Sonnet models and one Haiku model can produce up to 300k output tokens in a batch request. The Haiku model is Claude Haiku 5.5. On the Sonnet side, support covers Claude Sonnet 4.6, Claude Sonnet 5 and Claude Sonnet 5.5. The Opus group is Claude Opus 4.6, Opus 4.7, Opus 4.8, Opus 5 and Opus 5.5. All nine reach that limit in the same way, through the Message Batches API with the beta header `output-300k-2026-03-24`.